**Q: New to this. What's the overall checklist for connecting Microsoft Entra ID to the Claude API? Is it different for each Azure service?**

Workload Identity Federation, where an Entra token is exchanged for an Anthropic access token, has the same four steps on every Azure platform:

1. Register the token audience by creating one app registration in your Entra tenant that stands for the Claude API.
2. Set up the identity that your platform uses, which is a managed identity or, on Azure Kubernetes Service, Entra Workload Identity.
3. Configure Anthropic by registering your tenant's Entra issuer, creating a service account, and writing a federation rule that matches the token's claims.
4. At runtime, have the workload exchange its Entra token at `POST /v1/oauth/token` and call Claude with the resulting access token.